**Q: I just became an owner for our agency's Claude for Government organization. Where do I see who has access and adjust it person by person?**

Open the **Users** page in the organization admin portal. It lists everyone in your Claude for Government organization, and it is where organization owners manage each individual's role, seat tier and usage limits. A role decides what someone can do in the admin portal, while a seat tier governs which Claude models they can use and how much.

If the list is long, use **Filters** to narrow it by role or by seat tier. The same control lets you include deactivated accounts when you need to see them. Adding new people to the organization is a separate process from managing them on this page.